**Why the gateway runs in a container**

A Mac cannot reach the loopback interface of Docker Desktop's Linux VM, and that loopback is where a sandbox's supervisor dials the gateway under NVIDIA OpenShell 0.1.2's docker driver. The supervisor is one of two containers per sandbox: it has host networking, a read-only root and the user `nobody`, while the workload container is non-root, holds no capabilities and has `network_mode=none`. Having found this on Apple silicon, the openshell-policy reference in claude-quickstarts containerizes its gateway and ops tooling in `stack/openshell/` and `scripts/ops`.